To rename a Claude Managed Agents memory store on Amazon Bedrock, rewrite its description or adjust its metadata, a developer sends one kind of request. The body may include any of `name`, `description` and `metadata`, because none of the three is required. This operation is called Update a Memory Store, it is in beta, and it is a POST to `/anthropic/v1/memory_stores/{memory_store_id}`. Memory stores are the named containers that hold agent memories, and only a store that is not archived accepts the update.

```json
{"name": "User Preferences", "description": "Per-user preferences and project context."}
```